Claude Code sessions on an API key, Bedrock or Vertex lack the built-in `Artifact` tool, which requires a claude.ai login. Such sessions therefore miss a requirement of project-artifact, Anthropic's plugin for publishing project status pages, since the plugin depends on that tool. On plan availability, the project-artifact README says Claude Code Artifacts are in beta for Team and Enterprise plans.